**Finding out which vaults exist through the Claude API**

A developer who needs an inventory of vaults can get one from the Claude API, a page at a time. Each entry that comes back is a `BetaManagedAgentsVault` object, the type that represents a vault. The request is a `GET` sent to `/v1/vaults`, and the operation behind that path is named List Vaults. It is a beta endpoint, and because its output is paginated, a long list may take several calls to read in full.

```
GET /v1/vaults
```